At a logistics firm, network engineer Hana looks after a Claude apps gateway that sends sign-in traffic through a proxy. She also has `NO_PROXY` set in the gateway's environment, and she needs the proxy to receive the identity provider's hostname during sign-in.

Claude Code 2.1.331 added an environment variable for Claude apps gateways that does this:

```
CLAUDE_GATEWAY_IDP_CONNECT_BY_HOSTNAME=1
```

It works together with this gateway setting:

```
oidc.use_proxy: true
```

With both in place, sign-in requests hand the proxy the hostname of the IdP (identity provider), even when `NO_PROXY` is set. The changelog describes this for an `https` IdP. Hana therefore checks three things: the variable is `1`, `oidc.use_proxy` is `true`, and her provider's address uses `https`.